# Memo to a teammate connecting an MCP server to our agent

You are about to attach an issue-tracker MCP server to an agent on Claude Managed Agents (beta). Each tool has a permission policy, which determines whether the server allows a call (`always_allow`), holds it for our approval (`always_ask`) or evaluates it (`auto`). The general recommendation is `auto` on most tools. A tool moves to `always_ask` when we cannot undo its changes outside the sandbox, or when relayed end-user text or text in a tool result should not be enough to make it run.

For the MCP toolset, work in two layers. Put `always_ask` in `default_config` first. Any tool without its own policy then waits for approval, including one that the MCP server adds next month. After that, go through the tools one at a time in `configs`. A tool that only reads issues gets `auto`, and so does a tool that changes data, such as relabeling an issue. Give `always_ask` to a data-changing tool whose change we cannot reverse, such as a permanent delete.

While you are in the agent definition, check two defaults. The agent toolset defaults to `always_allow` and runs every call with no approval. Custom tools, the ones our application executes, also default to `always_allow`, which passes each call to us unchecked. Set them to `auto`, or to `always_ask` if their effects are irreversible or relayed end-user text alone should not run them. Our handler should execute only the calls that were allowed.

One behavior may look like a bug during testing. If an issue returned by the MCP server contains a link, `web_fetch` will not open it on that basis, because an MCP tool result is not an accepted URL source.